**You know the Compose version. Here is what differs on Helm and Argo CD**

This guide is for someone who has run the Claude Enterprise MCP tunnel stack with Docker Compose and now adds another install to a Kubernetes cluster where `mcp-tunnel` is already running.

**Naming the install.** With Compose, the name lives on the directory that holds `docker-compose.yaml`, since the project is named after that directory. Helm spreads it wider: the release and the namespace use it, and the certificates' Secret ends up with the same name. Argo CD puts it on the Application and that Application's namespace.

**Picking the name.** Taking `mcp-tunnel` again can replace the live stack, so leave that install alone and choose something like `mcp-tunnel-3`. A Helm release name that drops `mcp-tunnel` altogether causes a different problem. Deployments, Secrets, and Jobs are then prefixed `<release-name>-mcp-tunnel`, which the documented commands miss.

**Directories still matter.** Do the Helm work in a new directory, so that the existing install's `values.yaml` and `rendered.yaml` remain its own. From setup onward, swap the new name in for `mcp-tunnel` whenever a step or command concerns the new install, and only then.

**Using your own registry.** On Compose you set `PROXY_IMAGE` and `TUNNEL_CLIENT_IMAGE` in `.env`. The Helm counterpart is in `values.yaml`:

```yaml
gateway:
  image:
    repository: <your-copy>
tunnel:
  client:
    image:
      repository: <your-copy>
```

Setting `repository` alone lets the chart's digests take effect. Add your pull Secret under `imagePullSecrets`. If the images were built for a forward proxy, set `digest` for them as well.